**`httpx.ConnectError` where upstream gives `httpx.ConnectTimeout`**

Upstream httpx-aiohttp and the copy of it inside the Anthropic SDK for Python disagree on one exception type. For a certain aiohttp connection error, upstream's mapping yields `httpx.ConnectTimeout`, while the SDK's vendored `transport.py` yields `httpx.ConnectError`. Anthropic PBC made this edit to `AIOHTTP_EXC_MAP`, the exception mapping, to avoid labeling a non-timeout connection failure as a timeout. The aiohttp exception affected is `aiohttp.ClientConnectionError`.